**Briefing: the webinar "Build Agents with the Claude Platform on Google Cloud"**

**Event.** Anthropic and Google Cloud scheduled a joint webinar titled "Build Agents with the Claude Platform on Google Cloud" for November 17, 2026, from 10:00 to 11:00 AM PT.

**Subject.** Anthropic's page for the event states that "The full Claude Platform is now on Google Cloud." The offering that delivers it is named Claude Models on Google Cloud (Anthropic managed). Under that offering, according to the same page, Anthropic operates the platform.

**Format.** The hour was planned around three activities. Attendees would watch an agent come together step-by-step, see how setup and governance work in a Google Cloud project, and get their questions answered live in the chat.

**Speakers.** Three featured speakers were listed, one from Anthropic and two from Google Cloud:

- Roy Arsan works in Applied AI at Anthropic.
- Ivan Nardini is a Developer Relations Engineer (AI/ML) at Google Cloud.
- Esra Duygun is a Machine Learning & AI Specialist at Google Cloud.

**Technical topics.** The listed topics named six capabilities in two groups. The first group concerned how to build an agent, and it covered code execution, the Files API, Agent Skills and the Advisor tool. The second group concerned how to manage cost and performance, and it covered prompt caching and batch processing.